Noor coordinates events for a trade association and hands Claude long multi-step jobs in Cowork. It halts at each calendar booking, and she has no option to approve bookings for good, although her admin says that action was already cleared.

Cowork has an extra gate for the write tools of Claude's Microsoft 365 connector. Members can choose Always allow, meaning Claude uses a tool without asking, only when the organization setting Allow "Always allow" for connector tools is on, and it is off by default. Creating an event is also one of the 11 Outlook, Calendar, and Teams tools limited for Team and Enterprise organizations that added the connector before November 9, 2026. For those tools, the admin must also have set the individual tool to Always allow. Noor's admin did that part and still has to turn on the organization setting.